**Does my customer have to sign off on every Claude API call we bill to them, or is linking a one-time thing? I'm sketching the design for Linked billing.**

The customer approves your app once. Linked billing, part of the Claude Platform OAuth beta, links a customer in three steps:

1. Your back end creates a user profile (your record for that customer) one time and stores its ID.
2. When the person clicks your link button, your back end sends a pushed authorization request to `auth.claude.com` and redirects the browser to the approval page. The person signs in, selects the organization, and approves.
3. `auth.claude.com` redirects back with a code. Your back end checks `state` and `iss`, exchanges the code for the connection ID and OAuth tokens, and stores them.